**I assumed a memory store's history came back oldest first, but my results look reversed. And how do I get past the first batch?**

Newest first is the intended order. List Memory Versions (`GET /v1/memory_stores/{memory_store_id}/memory_versions`, beta in the Claude API) returns two fields. `data` is one page of `memory_version` objects, each recording a change to a memory, sorted by `created_at` descending, with `id` breaking ties. `next_page` is the value that fetches the following page.

To page through the history, leave out the `page` query parameter on the first request. On each later request, send the previous response's `next_page` value as `page`. Stop once `next_page` comes back `null`, which means no results remain.